`context.WithCancel(ctx)` links the session tool runner, which executes custom tools for Claude Managed Agents in the Go SDK, to your own event loop. It yields `runCtx` and `stop`. A goroutine runs the loop, `followSession(runCtx)`, with `defer stop()`, and the same `runCtx` goes to `NewToolRunner`. In this code, `runTests` is an `anthropic.BetaTool`.

```go
runCtx, stop := context.WithCancel(ctx)
go func() {
    defer stop()
    followSession(runCtx)
}()

runner := client.Beta.Sessions.Events.NewToolRunner(runCtx, session.ID, anthropic.SessionToolRunnerOptions{
    Tools: []anthropic.BetaTool{runTests},
})
defer runner.Close()
```